# Questions About MCP's Plan for One Transport

These answers describe the Model Context Protocol (MCP) roadmap as updated on 2026-11-16. The roadmap states current thinking, so the plans below may change or be deferred.

**Why is transport a priority at all?**
The 2026-07-28 release made a remote MCP server a normal HTTP workload. MCP leans more and more on HTTP specifics, such as headers and status codes, to carry transport-level information.

**What trouble does that cause?**
Local servers communicate over stdio, meaning stdin and stdout. Each HTTP-native feature therefore needs a second design just for stdio, or else it doesn't work locally. SDKs keep two transport pipelines. Protocol metadata now appears in both HTTP headers and message fields, and servers have to cross-validate the copies.

**Which part of the roadmap addresses this, and who leads it?**
The second priority area, HTTP-Native Transport Unification and Hardening, does. Core Maintainers Kurtis Van Gent and Nick Cooper are responsible for it. Their goal is one transport model, with standard HTTP practice layered on top.

**How would local servers fit a single model?**
Through a deliverable called HTTP over stdio, assigned to the Transports Working Group. Streamable HTTP would become the single binding, and local servers would speak it over stdin/stdout.

**Would local servers stop being subprocesses?**
The intent is to keep what a subprocess offers. The maintainers believe that HTTP/2 over stdio can supply multiplexed HTTP transport while retaining a subprocess's security and lifecycle guarantees.

**Is anything else in view for this area?**
Caching is the other listed deliverable. Past those two, the maintainers want to look at standardized error handling across all surfaces, at capability scoping for tool lists after SEP-2575 (a Specification Enhancement Proposal), and at a secure way to provide servers with configuration options.